**So once I turn cross-matter context on in the corporate-legal plugin, Claude pulls in all my matters automatically?**

No, switching the flag on doesn't change what loads by default. Under the matter-workspace skill in Anthropic's claude-for-legal repository, setting `Cross-matter context:` to `on` in the practice-level CLAUDE.md permits a skill to read files across matter folders only when you explicitly ask for it. The skill's sample request is "compare our position on liability caps across the last five vendor matters." Absent a request for that kind of cross-matter view, only the active matter is loaded, even with the flag on.